**Why a mod's sidebar pane opens at a width the mod didn't ask for**

In Claude Code, a person who resizes a mod's pane beside the transcript sets the width that later panes use in that spot. The choice carries over between sessions, so a resize from a previous session still applies. It can't go beyond 45% of the terminal's width, the cap that also covers the mod's own request. A mod author who sees a requested width ignored should know that the user's setting overrides the `columns` value given to `$.ui.open`, as in the JavaScript call `await $.ui.open({ id: 'hello-tabs', columns: 50 })`.